Noor's setup script creates a machine identity for her CI jobs and grants it workspace access on the next line. Sometimes the grant fails with "not found", although the creation clearly succeeded.

The Admin API's service account endpoints can lag behind creation. An object made a few seconds ago can briefly return 404 or be missing from a list. The remedy is to retry on 404 whenever a call references something just created. In the Python SDK (`anthropic>=1.1.0`, with the required `org:admin` OAuth credential):

```python
def retry_on_not_found(call, attempts: int = 6, delay: float = 5.0):
    for attempt in range(attempts):
        try:
            return call()
        except anthropic.NotFoundError:
            if attempt == attempts - 1:
                raise
            time.sleep(delay)

grant = retry_on_not_found(
    lambda: client.beta.organization.service_accounts.workspaces.add(
        service_account.id, workspace_id=workspace.id, workspace_role="workspace_developer"
    )
)
```

After six failed attempts the helper raises the error. A fresh grant can also take a moment to appear in the service account's workspace list.